A school-bus routing service written in Python looks up each job's ending in a fixed dictionary of labels, which raises `KeyError` for anything unlisted. The jobs are workflow runs in Claude Managed Agents (beta), executions of a program the agent wrote to run many agents, and the ending is the `result` on `workflow_run.status_ended`. Code that reads it needs two fallbacks. A `result.type` it doesn't recognize is a run that ended some other way. An `error.type` it doesn't recognize still counts as an error.

```python
def label(result: dict) -> str:
    if result["type"] in ("completed", "stopped"):
        return result["type"]
    if result["type"] == "error":
        kind = result["error"]["type"]
        if kind in ("timeout_error", "program_error",
                    "thread_limit_error", "unknown_error"):
            return kind
        return "error"
    return "ended some other way"
```

In every branch the run is over, so the service closes the job.